A compaction edit in `context_management` and a set `output_config.task_budget.remaining` each prevent on-demand compaction (beta `compact-2026-09-04`) on a Claude SDK tool runner. The runner drops `context_management` from the request that asks for the summary, but it can't compact while that field contains a compaction edit, so use one kind of compaction per runner. The task budget is sent unchanged, which means a set `remaining` makes the compaction request return a 400 error. Leave it unset.